**PgBouncer in transaction mode in front of the database. Problem for rolling self-hosted Claude Managed Agents back?**

It can be, depending on two version numbers. Self-hosted Claude Managed Agents releases 0.18.0 and earlier can stall when they sit behind PgBouncer 1.26 or later running in transaction mode. If you are returning to one of those releases and your PgBouncer is 1.26 or newer, leave transaction mode as part of the rollback. This is one of the changes needed outside the old release's own files (the Kubernetes values files, or `.env` and `compose.config.yaml` on Docker Compose).